A new server certificate, signed by the install's own certificate authority (CA), appears on a Claude Enterprise MCP tunnel install when the current one is down to 30 days or less. The proxy of that install keeps running without a restart, and neither a token nor an API call is used. This is the work of the daily renewal, available with a setup token or your own CA. Verify it per install, and track the CA's expiry separately on the tunnel's page, because renewal ignores it.